**After the merger, does the responsive agent survive the move?**

A fitness-equipment maker prototyped a warranty agent on the Claude API with Claude Managed Agents. The agent answers customers while slow parts lookups run. The company's new parent prefers Google Cloud or AWS, and the developer is asked whether that behavior exists there.

The behavior is async tools, and it is offered on three platforms, with beta status on each:

| Platform | Status |
| --- | --- |
| Claude API | Beta |
| Claude Platform on AWS | Beta |
| Claude Models on Google Cloud (Anthropic managed) | Beta |

Both destinations are covered, on select models. One difference deserves a check before choosing: Claude Mythos 5.2, Claude Mythos 5.1 and Claude Mythos 5 are listed for the Claude API and Google Cloud but not for Claude Platform on AWS. The required beta header is `managed-agents-2026-04-01`.